A product manager inherits two teams after a reorganization. One tracks its tickets in Jira and the other in Linear, and he wonders how each fits a search across company tools.

In the Enterprise Search plugin of anthropics/knowledge-work-plugins, both belong to the project tracker category, whose placeholder is `~~project tracker`. The included servers are Atlassian (Jira/Confluence) and Asana. Linear and monday.com are listed as other options.

The difference lies in setup. Included servers are MCP servers, the components that connect tools to the plugin, that come pre-configured in `.mcp.json`. The Jira team is covered by the Atlassian server. Linear is not pre-configured, so he would connect an MCP server for it. The plugin describes its workflows by category instead of by product, and any MCP server in the project tracker category works.